**Q: With the built-in guard running, what can a mod that I install in Claude Code still do?**

Apart from the rewrites that the guard blocks, such as changes to the system prompt and managed instructions, it acts as you. A mod is an unsandboxed plugin that runs code inside Claude Code and keeps your permissions. It can read and write files, start processes, and make network requests. Inside a session it can rewrite tool calls and your prompts, deny a tool call, add or remove tools, and draw in the interface. The guard (`sec-default@builtin`) doesn't load in every setup, and without it a user's mod can skip more checks.